A research software engineer supporting a genomics group keeps getting questions that go beyond the bundled guidance. One person wants a worked lesson, another is looking for shared models, and a third suspects a bug in the library. The scvi-tools skill in Anthropic's bio-research plugin names four key resources outside the skill itself.

The scvi-tools documentation is at https://docs.scvi-tools.org/, and the tutorials sit on the same site at https://docs.scvi-tools.org/en/stable/tutorials/index.html. The Model Hub is on Hugging Face at https://huggingface.co/scvi-tools. The GitHub issues belong to the scverse/scvi-tools repository, at https://github.com/scverse/scvi-tools/issues.

The engineer can send the learner to the tutorials, the colleague seeking models to the Model Hub, and the one with the suspected bug to the issues page. For debugging within the skill, it also directs users to its own `references/troubleshooting.md`.